A middle path exists for MCP tunnels in Claude Enterprise: the certificate authority (CA) comes from you, yet issuing and renewing the server certificate stays with the setup component of the tunnel stack. After you create the CA, someone with the Owner or Primary Owner role adds it. Be aware that its key ends up in the deployment, just as it does with a setup token. Among the three certificate options, this one is called "your own CA."